# Worked example: a pasteable SEO fix in a Small Business plugin artifact

Suppose a skill in Anthropic's Small Business plugin has written a new homepage title tag for Ridgeline Mechanical and delivers it on an HTML page that follows the plugin's artifact style guide.

The header's `.brand-mark` reads RM, a two-letter monogram drawn from the business name. It is set in `--font-display`, colored `--accent` on `--accent-soft`, in the same shape that every other page uses. The recommendation sits in a ledger-card panel: `--paper-raised` on `--paper`, `1px solid var(--line)`, `padding: 1.5rem` and a modest `border-radius: 6px`.

Because the owner will paste the text elsewhere, it goes in a copy block, the component also meant for email drafts and job posts.

```html
<div class="copy-block">
  <button class="copy-btn" onclick="copyBlock(this)">Copy</button>
  <pre>Add this to your homepage title tag: "Ridgeline Mechanical — Same-Day HVAC Repair, Denver Metro"</pre>
</div>
<script>
function copyBlock(btn) {
  const text = btn.nextElementSibling.textContent;
  const done = () => { btn.textContent = 'Copied'; setTimeout(() => btn.textContent = 'Copy', 1500); };
  if (navigator.clipboard?.writeText) {
    navigator.clipboard.writeText(text).then(done).catch(() => fallbackSelect(btn));
  } else {
    fallbackSelect(btn);
  }
}
function fallbackSelect(btn) {
  const range = document.createRange();
  range.selectNodeContents(btn.nextElementSibling);
  const sel = window.getSelection();
  sel.removeAllRanges();
  sel.addRange(range);
  btn.textContent = 'Selected — press Cmd/Ctrl+C';
}
</script>
```

When the owner clicks, `copyBlock(btn)` passes the `<pre>` text to `navigator.clipboard.writeText`. On success the button reads "Copied" for 1500 ms and then returns to "Copy". Should the Clipboard API be absent or the call fail, `fallbackSelect(btn)` highlights the text and prompts the owner to press the shortcut. The sandbox may block the API, so the guide says to test and not to assume that copying always works.